**Q: My alerting only matches `storage_not_approved`. That's the one approval error in Enterprise Frontier Safeguards, right?**

It's one of three. In a workspace with Enterprise Frontier Safeguards (EFS) on, Anthropic can refuse a request for lack of approval. The response is a 400 error, and the specific code is in `error.details.error_code`. That field holds one of these values:

- `storage_not_approved`
- `human_review_exemption_not_approved`
- `access_transparency_not_approved`

An alert that matches only the first value misses refusals that carry either of the other two. Have your rule read `error.details.error_code` on 400 responses from the EFS workspace and compare it against all three strings.